`message_delta` is the Claude Messages API stream event that reports why a response stopped. When the response ends with a tool call, it carries `"stop_reason": "tool_use"` together with `usage.output_tokens`, and `message_stop` comes next. The earlier `message_start` event also has a `stop_reason` field, but its value there is `null`.

```sse
event: message_delta
data: {"type":"message_delta","delta":{"stop_reason":"tool_use","stop_sequence":null},"usage":{"output_tokens":89}}

event: message_stop
data: {"type":"message_stop"}
```